"Why is this summary all figures and almost no sentences?" asked a clinical operations lead seeing a trial's short record for the first time. The density is deliberate. In the Clinical Trial Forecast skill from the anthropics/life-sciences GitHub repository, the `trial_checklist_condense` prompt has Claude write a trial card, returned as `card_markdown`, of no more than 250 words. The prompt says the card should be "packed with numbers, because cards are what later agents search."

The skill runs its steps through separate sub-agents, and trial cards are written in phase 2, ahead of the research, model and report phases. The card is therefore built for those later agents to search. For narrative and tables, the lead can turn to the same trial's `analysis_markdown`, which may run up to 2,500 words.